Eight months ago, a QA engineer wrote her team's project notes for Claude Code and ticked the job off as finished. Since then the team has switched test tools and reorganized several folders. The notes live in CLAUDE.md, the file Claude automatically incorporates into every conversation, and Anthropic's CLAUDE.md guide, published November 25, 2025, advises treating its customization as an ongoing practice rather than a one-time setup task. The guide gives three reasons: projects change, teams learn better patterns, and new tools enter the workflow. A well-maintained CLAUDE.md, it says, evolves with the codebase, continuously reducing the friction of working with AI assistance on complex software. For her, that means reopening the file to update the testing instructions and directory list, and returning to it whenever the project shifts again.